**`run_tool(name, tool_input)`: a dispatcher that raises errors (Python)**

`run_tool` is an application-written function that executes whichever tool Claude requested through the Claude API. It can signal two kinds of problems by raising `ValueError`: input that fails validation, and a tool name that it does not recognize. The agentic loop that calls it catches either exception in an `except` branch and returns the text to Claude in a `tool_result` block with `"is_error": True`.

```python
def run_tool(name, tool_input):
    if name == "create_calendar_event":
        if "attendees" in tool_input and len(tool_input["attendees"]) > 10:
            raise ValueError("Too many attendees (max 10)")
        return {
            "event_id": "evt_123",
            "status": "created",
            "title": tool_input["title"],
        }
    raise ValueError(f"Unknown tool: {name}")
```